A business school student has to present an example of a large, international insurer putting AI to work in its core business. She wants a company whose reach is clearly global, and a published account that she can cite in class.

AIG fits both needs. It is a global insurance organization that helps businesses and individuals in over 200 countries and jurisdictions protect their assets and manage risks. Anthropic made AIG the subject of a customer case study titled "Reinventing commercial underwriting," published on claude.com. The study describes how AIG collaborated with Anthropic to build workflows in a highly regulated industry, including Underwriting by AIG Assist, a tool that began with the Claude 2.0 model. For her opening slide, the student can introduce AIG by its footprint of more than 200 countries and jurisdictions and cite the case study by that title.